Two days before a workshop in which a team builds a feature together, the team should review its preparations. Missing documents or test cases mean the use case should change, since the workshop leaves no time to write them. Such a workshop is one way to put a chosen bottleneck solution through a single real change, on the team's own code and controls, until it reaches production and can be measured against the baseline. Anthropic gives this advice as Step 3, "Fix the bottleneck you picked", in "The path to an AI-native SDLC".